**Got a Slack OAuth token. How does it get into a Managed Agents vault? PHP.**

Add it as a credential with `$client->beta->vaults->credentials->create`. In Claude Managed Agents (beta), a vault stores credentials for MCP servers, and an OAuth one has the type `mcp_oauth`. Its `auth` array also names the server in `mcp_server_url`, and carries `access_token`, an `expires_at` timestamp and a `refresh` block:

```php
$credential = $client->beta->vaults->credentials->create(
    vaultID: $vault->id,
    displayName: "Alice's Slack",
    auth: [
        'type' => 'mcp_oauth',
        'mcp_server_url' => 'https://mcp.slack.com/mcp',
        'access_token' => 'xoxp-...',
        'expires_at' => '2026-04-15T00:00:00Z',
        'refresh' => [
            'token_endpoint' => 'https://slack.com/api/oauth.v2.access',
            'client_id' => '1234567890.0987654321',
            'scope' => 'channels:read chat:write',
            'refresh_token' => 'xoxe-1-...',
            'token_endpoint_auth' => [
                'type' => 'client_secret_post',
                'client_secret' => 'abc123...',
            ],
        ],
    ],
);
```

The `vaultID` argument identifies the existing vault that receives the credential.